**Where does the workspace go when deleting a Skill on Google Cloud?**

*I'm on Google Cloud, the Anthropic managed option, and want to delete a Claude Skill. How do I say which project and workspace I mean, and what credential do I send?*

Both the project and the workspace ID are part of the URL, and the credential is an access token from gcloud:

```bash
curl https://claude.googleapis.com/v1/projects/$ANTHROPIC_GOOGLE_CLOUD_PROJECT/locations/global/workspaces/$ANTHROPIC_GOOGLE_CLOUD_WORKSPACE_ID/invoke/v1/skills/$SKILL_ID \
    -X DELETE \
    -H 'anthropic-version: 2026-10-21' \
    -H "Authorization: Bearer $(gcloud auth application-default print-access-token)"
```

The host for Google Cloud (Anthropic managed) is `claude.googleapis.com`. The path names the project, the `global` location and the workspace, followed by `/invoke` and the Delete Skill path `/v1/skills/$SKILL_ID`. The shell runs `gcloud auth application-default print-access-token` and passes its output as the bearer token in the `Authorization` header.